**`tags` in Get chat messages**

`tags` is a chat-level map in the Compliance API's Get chat messages response. It maps each tag key's text to its value's text, and it covers only the tags set on the chat itself. A project's tags are not included. The map is empty in four cases: the chat has no tags, `deleted_at` is set, the chat is currently in a project, or its tags aren't served. An empty `tags` value, shown as `{}`, does not always mean that the chat has no tags.